**Where the Linear bridge's setup pitfalls are documented**

Five gotchas are called out for anyone setting up the Linear × Claude Managed Agents bridge: the open install endpoint, retrieve-then-filter, the 10-second ack rule, `actor=app` OAuth and workspace-scoped webhooks. They are written down in one file together with a checklist in the order to follow and a table for debugging. The quickstart's CLAUDE.md has Claude read that file, after invoking the `/claude-api` skill, and take the user through it one step at a time. The file is `skill.md` in the quickstart directory.